**Q: We want every Claude Code data point labeled with the department or team it came from. Is there a way to add our own tags?**

Set your own keys in the `OTEL_RESOURCE_ATTRIBUTES` environment variable. Custom keys such as `department` or `team.id` then appear as attributes on Claude Code's OpenTelemetry metrics and events, next to built-in ones like `session.id` and `organization.id`.

Their inclusion is controlled by `OTEL_METRICS_INCLUDE_RESOURCE_ATTRIBUTES`, which defaults to true, so no second step is needed unless someone has changed that variable. One exception applies to naming: in sessions signed in to a Claude apps gateway through `/login`, any `user.*` or `identity.*` keys you set this way are ignored, because the gateway identity is applied last.